**Reference sheet: MCP connectors in anthropics/financial-services**

In Claude for Financial Services, Anthropic's anthropics/financial-services repository, a connector is an MCP (Model Context Protocol) server that links Claude to a firm's data. That data may sit in terminals, research platforms or document stores. The connectors are not spread across the plugins. They are gathered in the core financial-analysis plugin, at `plugins/vertical-plugins/financial-analysis/.mcp.json`, and every other plugin shares that set.

The repository's README names these providers: Daloopa, Morningstar, S&P Global, FactSet, Moody's, MT Newswires, Aiera, LSEG, PitchBook, Chronograph, Egnyte and Box. It gives one URL for each.

| Provider | MCP URL |
|---|---|
| Daloopa | `https://mcp.daloopa.com/server/mcp` |
| Morningstar | `https://mcp.morningstar.com/mcp` |
| S&P Global | `https://kfinance.kensho.com/integrations/mcp` |
| FactSet | `https://mcp.factset.com/mcp` |
| Moody's | `https://api.moodys.com/genai-ready-data/m1/mcp` |
| MT Newswires | `https://vast-mcp.blueskyapi.com/mtnewswires` |
| Aiera | `https://mcp-pub.aiera.com` |
| LSEG | `https://api.analytics.lseg.com/lfa/mcp` |
| PitchBook | `https://premium.mcp.pitchbook.com/mcp` |
| Chronograph | `https://ai.chronograph.pe/mcp` |
| Egnyte | `https://mcp-server.egnyte.com/mcp` |
| Box | `https://mcp.box.com` |

Two of these addresses do not contain the provider's usual domain name. The S&P Global connector is served from `kfinance.kensho.com`, and the MT Newswires connector is served from `vast-mcp.blueskyapi.com`. Three addresses lack a final `/mcp` path: Aiera and Box are listed as bare hostnames, and the MT Newswires URL ends in `/mtnewswires`.

A listing does not guarantee access. The README notes: "MCP access may require a subscription or API key from the provider."